**Q: I've set up OAuth integrations for years, and I always register my own client first. Do I have to do that for a Claude custom connector too?**

Only if the server demands it. When a custom connector (Claude's connection to a remote MCP server) uses the "OAuth" sign-in method, you pick how Claude identifies itself to the server from three options:

- "Claude's OAuth client (CIMD)"
- "Automatic registration (DCR)"
- "Your own OAuth client"

Choose "Your own OAuth client" only when the server's documentation says it requires a client you register yourself. Otherwise, use one of the other two. The same three choices appear whether you add the connector on an individual Pro or Max plan or add it for a Team or Enterprise organization.